Which device, app or network connection lies behind a Compliance API activity? A SIEM (security information and event management system, for example Microsoft Sentinel, Cribl, Splunk or Datadog) can answer through joins. Device and endpoint inventory, along with the requesting client app, match on `actor.user_agent`. VPN, network and endpoint logs match on `actor.ip_address`. Any source at all can be lined up by time window with `created_at`. Actor types such as `scim_directory_sync_actor` and `anthropic_actor` omit the two actor fields, which makes a prior check of `actor.type` necessary.